# Worked Example: Prerequisites & Setup for a Claude Cookbook

Suppose an author is drafting the Prerequisites & Setup part of a notebook for anthropics/claude-cookbooks and follows the cookbook-audit skill's style guide.

The author first lists requirements. The guide wants software ones (its examples are python >= 3.11 and anthropic>=0.71) alongside non-software ones (such as working knowledge of Python or familiarity with RAG architecture). Using the guide's template, the author fills in three groups. Required Knowledge holds Python fundamentals and a basic understanding of APIs and JSON. Required Tools holds Python 3.11 or higher and an Anthropic API key. Recommended holds familiarity with async/await patterns and basic knowledge of RAG architecture concepts.

Next comes installation. The guide says to put `%%capture` on a pip install so that its noisy output is not printed to the Jupyter stdout, and it shows packages installed on one line rather than with a separate `%pip install` line for each:

```python
%%capture
%pip install -U anthropic scikit-learn numpy python-dotenv
```

A note then tells readers that their `.env` file should contain `ANTHROPIC_API_KEY=your_key_here`. The configuration cell loads it:

```python
import anthropic
from dotenv import load_dotenv

load_dotenv()

MODEL = "claude-sonnet-5-5"

client = anthropic.Anthropic()
```

Several of the guide's preferences meet in this cell. `dotenv` supplies the key, so the author does not assign it to `os.environ["ANTHROPIC_API_KEY"]` in code, which the guide says teaches bad habits. The client gets no `api_key=os.getenv('ANTHROPIC_API_KEY')` argument, which the guide calls redundant. The model name sits in a constant because a constant is easier to change; the guide's other example uses `MODEL = "claude-haiku-4-5"`.